**`microsoftAuthDefaultAccount` in Claude Desktop on 3P**

`microsoftAuthDefaultAccount` is a managed-configuration enum in Claude Desktop on 3P (third-party deployments), available since version 2.26454.0. With `enabled`, connecting Microsoft 365 on Windows uses the work account already signed in to Windows, though some cases still show the picker. The default `disabled` shows the account picker. Two conditions apply: `microsoftAuthBroker`, the key for how Microsoft 365 signs in, is not `disabled`, and the `tenantId` of the `microsoft365` entry in `managedMcpServers` is a tenant GUID, not `common`, `organizations` or `consumers`.

```json
{"microsoftAuthDefaultAccount": "enabled"}
```